After a refactor, a crossword-clue helper on Claude Haiku 4.5 (`claude-haiku-4-5-20251001`) starts failing every call with a 400 error. The only change: the opening words that the app writes for Claude's reply now come from a template file, and the file ends with a blank line.

Those opening words are a prefill, meaning text in an `assistant` message placed last in `messages` for Claude to continue. Claude 4.5 and earlier models accept one unless the model is retired on the platform in use, but the Claude API rejects a prefill whose last character is whitespace. The error's `message` names the cause. Trimming the text in Python fixes the request:

```python
prefill = template_text.rstrip()
messages = [
    {"role": "user", "content": clue},
    {"role": "assistant", "content": prefill},
]
```

All other models return a 400 error for any prefill, trimmed or not.